A controller at a regional furniture distributor spends the first week of every month buried in spreadsheets and wants help from Claude with the books. She also wants to know who made any add-on before she installs it. The Finance plugin, listed in the Claude plugin marketplace at claude.com/marketplace/plugins/finance under the Finance category, fits her need. It is described as streamlining finance and accounting workflows, from journal entries and reconciliation to financial statements and variance analysis, in order to speed up audit prep and month-end close. On the question of origin, the listing shows the Verified developer tier, which means the plugin comes from a developer whose identity Anthropic has verified. She installs it in Claude with the "Add to Claude" button on the listing.